The Claude for Financial Advisors plugin from Anthropic has a rule for contact details in a read of Schwab. Schwab returns email addresses, phone numbers and mailing addresses in full, and they appear in account profiles, document preferences and the status feed. Claude is told to leave them out of every field and document unless the advisor asked for them. When the advisor asks what contact details Schwab has on file for a client, Claude gives the ones that Schwab returned.